**spiffe-helper is writing my token to a file. What does my Python code need, and will it notice when the token rotates?**

Set `ANTHROPIC_IDENTITY_TOKEN_FILE` to the path that spiffe-helper writes, for example `/var/run/secrets/anthropic.com/token`. Also set `ANTHROPIC_FEDERATION_RULE_ID`, `ANTHROPIC_ORGANIZATION_ID`, `ANTHROPIC_SERVICE_ACCOUNT_ID` and `ANTHROPIC_WORKSPACE_ID`. The Anthropic Python SDK then handles Workload Identity Federation with no constructor arguments:

```python
import anthropic

client = anthropic.Anthropic()

message = client.messages.create(
    model="claude-opus-5-6",
    max_tokens=1024,
    messages=[{"role": "user", "content": "Hello, Claude"}],
)
```

Rotation is picked up without extra work. The SDK reads the file on every token exchange, so it always uses the most recently rotated JWT-SVID (the signed SPIFFE identity token) when it authenticates to the Claude API.